**Q: What kind of IDs does the Claude Code Discord plugin expect, and will my bot work in server channels as well as DMs?**

The plugin uses Discord snowflakes, which are numeric IDs. To get one, enable Developer Mode in Discord, then right-click and choose Copy ID.

Guild channels are opt-in, and you opt in per channel ID. The quick setup in the plugin's README covers only the default pairing flow for a single-user DM bot.

For anything beyond that, read the plugin's ACCESS.md file. It covers groups and multi-user setups, DM policies, guild channels, mention detection, delivery config, skill commands and the `access.json` schema.